**Q: I negotiate licenses regularly, so I want specifics. What does Anthropic's clause review skill examine in grants, warranties and indemnities?**

The `ip-clause-review` skill in the claude-for-legal `ip-legal` plugin gives Claude a list for each. License grants are reviewed for scope, exclusivity, territory, field of use, sublicensability, term, termination triggers, and royalty or fee structure. IP warranties are reviewed for non-infringement of third-party rights, authority to grant, and original work. IP indemnities are reviewed for scope, cap, procedure, and exclusions, and the exclusions the skill names are user modifications, combinations and unauthorized use. All three clause types belong to the skill's clause-by-clause review in Step 3, where each clause present in the agreement gets a risk rating and, if needed, a proposed redline.